**Unlinked status on the User profiles page**

**Unlinked** is what a customer's profile reads on the app developer's User profiles page once the customer's Linked billing connection has ended, as long as the app still exists and no new connection replaced the old one. Linked billing, in beta on Claude Platform, lets an app bill Claude API requests to a customer's Claude organization. The status isn't permanent: the developer can link that customer again with the same profile.